`is_coordinated` is a boolean in the project details returned by the Claude Compliance API. It states what kind of conversations a project holds: true means remote sessions, and false means chats. The meaning of the numeric field `chats_count` depends on it. That field gives the number of conversations in the project, which are its chats or, when `is_coordinated` is true, its remote sessions, counted up to 5,000.